For years Dmitri has highlighted text in his terminal and had it land on the clipboard straight away. With Claude Code in fullscreen rendering, highlighting a stack trace no longer copies it the way he expects, and he has started asking Claude to write snippets to a file so that he can grab them.

Fullscreen rendering in Claude Code tracks the mouse. Setting the environment variable `CLAUDE_CODE_DISABLE_MOUSE` to `1` disables that mouse tracking, which keeps the terminal's native copy-on-select behavior:

```bash
export CLAUDE_CODE_DISABLE_MOUSE=1
claude
```

Dmitri can still move through a long conversation, because keyboard scrolling with `PgUp` and `PgDn` keeps working. The `export` lasts for that terminal session only, so he puts the line in `~/.bashrc` to make it permanent.